Tool calls need their original messages in two cases, and both block the usual trim after threshold compaction (beta) on the Claude API. In the first, an async call's latest result before the summary has `status: "running"`. In the second, a `tool_result` inside the last three messages answers a call that sits further back. Test for both before swapping your list for the summary and those three messages. When one holds, leave the list intact, add the response to it, and continue the request. Detect each compaction by finding the `compaction` block itself, without relying on `stop_reason`.